**Q: I assumed the identity that Claude Code's self-hosted Agent Proxy uses to fetch secrets is separate from the one that sessions use for cloud calls. Is it?**

Not when the proxy has a cloud identity entry. With an `identity: aws_credentials` entry, sessions' calls use the same identity that reads your AWS Secrets Manager secrets. With an `identity: gcp_access_token` entry, sessions' calls use the identity that reads your Google Cloud Secret Manager secrets.

If you combine such an entry with a cloud secret manager, take two precautions:

- **AWS**: apply the AWS limits for the proxy's cloud identity, and keep Secrets Manager and other risky hosts out of that entry.
- **Google Cloud**: apply the Google Cloud limits, and keep Secret Manager and other risky hosts out of that entry.